**Migration memo: re-choosing effort when moving from Claude Sonnet 5 to Claude Sonnet 5.5**

Our three services call the Messages API and set `output_config.effort`, the parameter that trades response thoroughness against token use.

**What the levels meant on Claude Sonnet 5.** The default was `high` on both the Claude API and Claude Code, suited to complex reasoning, coding and agentic tasks where quality outweighs speed or cost. Our code-fixing agent used `xhigh`, the level for the hardest coding and agentic tasks. We never used `max`, which gives the absolute highest capability with no constraints on token spending. The analysis service ran at `medium`, the cost-saving step below the default, which is comparable to Claude Sonnet 4.6 at `high`. The chat service ran at `low`, meant for high-volume or latency-sensitive workloads such as chat and non-coding use cases.

**Why we can't copy those values.** Claude Sonnet 5.5 has the same five level names and also defaults to `high` on the Claude API. Its calibration differs, so a given level doesn't yield the amount of thinking it did on Claude Sonnet 5. Each service gets a fresh effort sweep on its evals.

**Where each sweep begins on Claude Sonnet 5.5.**

- *Analysis service:* `high`, the starting point for work that is neither agentic nor latency-sensitive.
- *Code-fixing agent:* `medium` for well-specified tasks, moving to `high` for harder or longer ones. This guidance covers agentic coding and multistep tool use.
- *Chat service:* `medium` or `low`, as for other latency-sensitive work.

No service moves to `xhigh` or `max` on Claude Sonnet 5.5 unless its evals show a quality gain there.